`max_input_tokens`, `max_tokens` and `capabilities` are the model capability fields that Anthropic added to the Models API on March 18, 2026. The last of the three is an object. Both of these Claude API endpoints began returning them:

```
GET /v1/models
GET /v1/models/{model_id}
```

Their purpose was discovery: a developer could query the API to learn what each Claude model supports.